Writing test fixtures for an event-alerting tool, a developer at an engineering firm labels every `cmek_preserve` sample "started by a person" and has no realistic payload to copy.

These events belong to Access Transparency on Claude Platform and record CMEK content preservation. On July 10, 2026, their documentation was expanded with a filter example, an example event payload, and two preservation reason codes:

- `policy_violation_investigation`
- `csae_report`

The update also clarified who can trigger the event. A preservation event is written whether the preservation was initiated by a human reviewer or by an automated safety pipeline. The developer's label is therefore wrong as a blanket rule: seeing a `cmek_preserve` event does not by itself show that a person started it. The fixtures can follow the example payload, cover both reason codes, and drop the label.